An operations manager keeps a list of questions that her company's report assistant fumbles. Top of the list is "What happened with INC-2023-Q4-011?", which brings back passages unrelated to that incident. She asks her developer what would actually change if they added exact-word search.

The ranking would change. BM25, a lexical search algorithm for retrieval-augmented generation (RAG) pipelines, where retrieved text feeds Claude's answer, weights query terms by rarity. Anthropic's Claude with Google Cloud's Vertex AI course runs this same query through BM25 after it failed with semantic search, which matches by meaning. BM25 identifies "INC-2023-Q4-011" as a rare, important term and ranks documents containing it much higher than documents that share only common words from the query. Instead of irrelevant sections, it returns those that contain the specific term, which semantic search alone had missed.